Client implementation mandates are listed as out of scope in the charter of the Skills Over MCP Working Group. The group can document patterns for how Model Context Protocol (MCP) clients work with agent skills, which are rich, structured instructions for agent workflows. It cannot require any specific client behavior.